`document` blocks and `citations` arrays each gained a restriction in the Messages API with Claude API version `2026-10-21`. A `document` block placed directly in an `assistant` message now returns a 400 error. A `text` block whose `citations` array is non-empty returns a 400 error when it appears in a `user` message, and this holds both for a block sent directly and for one nested inside a `search_result` block.